How long does a turn run before Claude Code sends its API request? The TypeScript Agent SDK reports that interval in milliseconds, counted from the start of the turn. The value needs Claude Code v2.1.162 or later, and results with an error subtype don't include it. On the success arm of `SDKResultMessage`, the final result message, it is named `time_to_request_ms`.

```typescript
import { query } from "@anthropic-ai/claude-agent-sdk";

for await (const message of query({ prompt: "Hello" })) {
  if (message.type === "result" && message.subtype === "success") {
    console.log(message.time_to_request_ms);
  }
}
```